**An empty dashboard after adding tracing**

A podcast-summarizing script calls Claude successfully, but no OpenTelemetry spans from the Anthropic SDK appear. Three checks apply.

First is ordering. The tracer provider, the object that creates spans and passes them to an exporter, must be registered before the first call. Second is installation: use the latest SDK, in Python `pip install --upgrade anthropic`, plus `pip install opentelemetry-sdk` if the application lacks it. Third is the environment, where `ANTHROPIC_OPEN_TELEMETRY` must not be `false`.

This Python example has the correct order and prints one `anthropic.messages.create` span:

```python
from anthropic import Anthropic
from opentelemetry import trace
from opentelemetry.sdk.trace import TracerProvider
from opentelemetry.sdk.trace.export import ConsoleSpanExporter, SimpleSpanProcessor

provider = TracerProvider()
provider.add_span_processor(SimpleSpanProcessor(ConsoleSpanExporter()))
trace.set_tracer_provider(provider)

client = Anthropic()

message = client.messages.create(
    model="claude-opus-5-6",
    max_tokens=1024,
    messages=[{"role": "user", "content": "Hello, Claude"}],
)
print(message.content)
```